**Decision guide: pre-built skill or your own, based on Box's experience**

When Box added document creation to its Box Agent with Anthropic's Skills API, a principle emerged: use pre-built skills where the expertise is general and already trained in, and build your own where the knowledge is yours. Anthropic's case study on Box suggests several questions to work through.

**Is this your company's strength?** Darryl Sladden, Staff Product Manager for AI at Box, located Box's strength in how enterprise content is managed, governed and put to work. "The intelligence to make a good slide is a different problem, and it's one Anthropic has already solved," he said.

**Can the expertise be written down?** PowerPoint generation relies on judgment that is hard to specify. Sladden said "PowerPoint files have a lot of taste" and that the trained-in "designer's mind" is what he finds most valuable. With the pre-built skills, the agent also analyzes spreadsheets by their full structure, not just text extracted by RAG (retrieval-augmented generation).

**Which step is hardest?** Box found orchestration over its content well-bounded, while making a document look right demands more from the model. Its routing therefore flips the common setup in which the larger model plans and a smaller one executes.

**What does security need to review?** For Box, the review covered two new data paths rather than a new trust boundary. The capability runs under Box's existing Anthropic agreement, which contractually ensures customer data isn't used for training, and the containers executing skill code last only minutes.

**Where is the capability heading?** Sladden said Box is betting on the trajectory of AI. "Our advice is to look at each capability not only how it is now, but how it will be in six months."